**Five calls in a row, same Claude system prompt, caching marker set, zero cache reads. I swear nothing changes between them. API bug?**

Suspect your prompt before the API. When `cache_read_input_tokens` in the response `usage` object stays at zero across repeated requests whose prefixes should be identical, a silent invalidator is at work: something alters the prefix without raising any error. Claude prompt caching is a prefix match on exact bytes, so a timestamp, a reordered JSON key or a different tool in the list is enough to break it.

The way to find the culprit is to capture the rendered prompt bytes from two of those requests and diff them. Compare what was actually sent, since a template that looks fixed in code can still render differently on each call.